A Zoom bot needs an access token before it can send messages under its own identity. According to the Team Chat skill in the partner-built Zoom plugin for Claude, the app gets one by POSTing to `https://zoom.us/oauth/token`, authenticating with the base64 form of its client ID and client secret joined by a colon, and setting the content type to `application/x-www-form-urlencoded`. The token comes back in `access_token`. This is the `client_credentials` grant used by the Zoom Chatbot API.

```javascript
const credentials = Buffer.from(`${CLIENT_ID}:${CLIENT_SECRET}`).toString('base64');

const response = await fetch('https://zoom.us/oauth/token', {
  method: 'POST',
  headers: {
    'Authorization': `Basic ${credentials}`,
    'Content-Type': 'application/x-www-form-urlencoded'
  },
  body: 'grant_type=client_credentials'
});
```